**What does `"ip_address": "0.0.0.0"` signify on memory events in the Compliance API Activity Feed?**

It signifies that no client address was recorded for the activity. This reading applies to four memory activity types: `platform_memory_store_created`, `platform_memory_created`, `platform_memory_updated` and `platform_memory_deleted`. The value says nothing about who acted. A user may have performed the action, or Anthropic may have, and `0.0.0.0` does not separate the two. If you were planning a rule that labels these entries as Anthropic's work, or as the user's, based on that address, the value can't support it.